**CVP scope in Claude Console workspaces**

In Claude Console, the Cyber Verification Program (CVP) takes effect only in the workspaces it is assigned to, and the Default workspace cannot be one of them. An organization can therefore assign CVP to a workspace reserved for internal work and route customer traffic through a different workspace that has no CVP. Using CVP for customer traffic is a separate matter and requires Anthropic's approval for external use.